Prompt architecture is the first thing to fix when tuning Claude API prompt caching, ahead of where `cache_control` breakpoints sit. It covers three decisions. The system prompt stays frozen, with no interpolated dates, modes or names. The tools and the model do not change mid-conversation. Forks, meaning side calls such as summarization, compaction or sub-agents, reuse the parent's exact prefix. These matter more than marker placement because caching is a prefix match, and a marker cannot rescue content whose prefix keeps changing.